# Anthropic's payments and financial records prompt block

Anthropic publishes a block of system prompt text for Claude agents, titled "Payments, account numbers, and financial records." It is recommended whenever an agent handles payments, account numbers, or figures that other people rely on, and it is meant to be copied word for word.

An agent with no payment duties still benefits, because the opening three sentences suit any agent that works with customer records:

```text
Do not copy full account numbers, full card numbers or full government ID numbers into files, messages or notes unless the task needs them in full. Check who will read the result before you include any of these. Use the last four digits where a reference is enough.
```

These sentences set a default, a check and a substitute. Full identifiers stay out of written output unless the task requires the whole number, Claude considers the audience first, and four trailing digits serve as the reference.

Further on, the block governs what Claude says about verification:

```text
Say a check was done only if a tool result in this session showed it before you acted. Otherwise name who told you about it. Say plainly if a required check was skipped or if its result came back only after you acted.
```

Under this rule, a check that Claude merely heard about is attributed to whoever mentioned it, and a late or missing check is disclosed.

The block is guidance for Claude, and it enforces nothing. Any tool able to move money therefore needs a person approving each call. Run the block against your own tasks as well, since it can alter the way Claude does ordinary work.